Some of the tokens billed for a function-calling request on the Claude API come from text that the developer never sent. To let the model call functions, the API supplies its own instructions automatically whenever the request uses the `tools` parameter. The total cost is the request's normal input and output tokens plus the tokens of these instructions. This addition is the tool use system prompt. On Claude Sonnet 5 with at least one tool, for example, it contributes 354 tokens under a `tool_choice` of `auto` or `none`.